**Briefing: reading a Configuration Interaction Audit report**

*What it is.* The report comes from the last stage of the attack-surface-analysis pipeline in the Claude Security plugin for Claude Code. That stage, the Configuration Interaction Audit, writes `findings/` and `inventory.md` on local disk only, in the layout that SKILL.md gives. Its report is delivered as the final message, stands alone and closes the pipeline. No handoff is written.

*What it counts.* The instruction is "Report numbers, not adjectives." A reader should expect these figures:

- The report counts the options inventoried and the security-relevant subset.
- It gives the enforcement points analyzed out of the total found, an enforcement point being a code location where a check actually executes.
- It counts the interaction-map connections, pairs and triples analyzed.
- It counts the known combinations recorded as covered.
- It gives findings per class and consequence, each with its minimal-set size.

*How findings are ordered.* Two measures set the rank. One is the exposure of the affected mechanism. The other is distance from the default configuration, because a combination that takes fewer changes to reach is likelier to be deployed.

*What the numbers leave out.* The audit covers runtime configuration, meaning config file and CLI, and excludes compile-time configuration. It analyzes combinations that are connected in code. Some interactions pass purely through data values and shared state, with no shared predicate, initialization or enforcement point, and these are caught only when their influence reaches an enforcement point. Claude is told to name that residue in the results rather than paper over it.